# Questions and answers: starting, chatting with, and leaving a Claude Code session

Claude Code behaves the same everywhere. The differences lie in where the session runs and whether your local configuration is available. The three arrangements are a cloud session, a local session, and a local session with Remote Control.

**Where can I launch a local session?**
From your terminal, your IDE, or the Desktop app with **Local** selected. You then chat in the place where you started it.

**What does Remote Control change?**
The code still runs on your machine, but claude.ai and the mobile app become additional places to chat. Such a session can be started from the terminal, the VS Code extension, the Desktop app, or your phone or browser.

**How does that differ from a cloud session, which also appears on my phone?**
A cloud session runs on a cloud VM, Anthropic-managed by default. It starts from claude.ai/code, the mobile app, the Desktop app with **Cloud** selected, or `claude --cloud`, and you chat from claude.ai, the mobile app, or the Desktop app.

**Which permission modes can I pick?**

| Session | Modes |
| :- | :- |
| Cloud | Accept edits, Plan, Auto |
| Local, in the terminal | All modes |
| Remote Control, from claude.ai and the mobile app | Manual, Accept edits, Plan, Auto |

The "all modes" entry describes the terminal specifically.

**What happens when I disconnect?**
The cloud session carries on. The local session does not. The Remote Control session lasts while it stays open on your machine.